**Locating polling and discovery details on a federation issuer**

A failure count and two timestamps sit together on the federation issuer in the Claude API's sample output for listing issuers: `consecutive_failures` (0 in the sample), `last_fetched_at` and `next_poll_at`. The object that groups them is `poll_status`. The fields `ca_cert_pem` and `discovery_base` are grouped elsewhere, next to a `type` of `"discovery"`, in the object named `jwks`. Both objects are shown for List Federation Issuers, the beta endpoint `GET /v1/organizations/federation_issuers`.